128 MB, four times the previous ceiling of 32 MB, became the largest request that the first-party Claude API allowed for Messages API calls and Token Counting API calls on October 28, 2026. A developer counting tokens for a 100 MB request, or sending it to the Messages API, was within bounds from that date. The limit that Anthropic changed is called the maximum request size.